# How to find the right Data Requests call in the Zoom Accounts API

Data Requests is one of the endpoint groups, called tags, listed in the Accounts reference file of the Zoom plugin's rest-api skill, which lives at `partner-built/zoom-plugin` in Anthropic's knowledge-work-plugins repository. It has 5 operations. Beyond Accounts and Dashboards, the file's other small tags are Information Barriers (5 operations), Roles (8) and Survey Management (4), and every one of them uses the base URL `https://api.zoom.us/v2`.

**To create a request.** One operation, `CreateDataAccessRequest`, creates either kind of data request, export or deletion.

```
POST https://api.zoom.us/v2/data_requests/requests
```

**To review earlier requests.** Switch the method on that path to `GET`. This is `GetDataRequestsHistory`, which lists data request history.

```
GET https://api.zoom.us/v2/data_requests/requests
```

**To see the files of an export request.** Append the request's ID. The operation `GetDownloadableFilesforDataRequest` lists the downloadable files for an export data request.

```
GET https://api.zoom.us/v2/data_requests/requests/{requestId}
```

**To get a file's download link.** This call sits under `files` and takes a file ID in place of a request ID. Its operation ID is `DownloadfilesfromDataRequest`, and it gets the download link for a data access request file.

```
GET https://api.zoom.us/v2/data_requests/files/{fileId}/url
```

**To cancel a deletion request.** Send `DELETE` to the same per-request path that lists export files. The operation is `CancelDataRequest`, and it cancels a data deletion request.

```
DELETE https://api.zoom.us/v2/data_requests/requests/{requestId}
```

The path `/data_requests/requests/{requestId}` therefore serves both request types: its `GET` concerns export requests and its `DELETE` concerns deletion requests.